**When `$.store` values are missing in cloud sessions**

`$.store`, the persistent key-value store of a Claude Code mod, is saved on the session's VM in an Anthropic-hosted cloud environment. Two cases leave it without values the mod wrote earlier. First, a user who starts a new cloud session gets a store with none of the values saved by earlier local or cloud sessions. Second, a user who reopens a session after its VM was reclaimed lands on a fresh VM, so even the values that this same session saved are gone. A default on each read, as in `(await $.store.get('count')) ?? 0`, handles both.